**Finding or stopping a job that an MCP server is running**

To look at a long job that a Model Context Protocol (MCP) server is running for Claude Code, or to stop it, wait until the server has accepted the job and then open the list for your app. Such a job is an MCP task, supported in VS Code and local desktop app sessions from v2.1.331 when feature flags are fetched. VS Code extension users run `/tasks`, and desktop app users open the **Background tasks** pane.